A developer wraps his review agent in a try block and assumes that no exception means a usable review. He would like to be sure before the next step tries to resume it. The Claude Cookbook's scheduled repository reviewer, built with the Python Claude Agent SDK, adds a second check after its `except ResultError` block (`ResultError` is what the SDK raises for a terminal error result):

```python
if first.subtype != "success" or first.session_id is None or not first.payload:
    print(f"REVIEW-CYCLE-INCOMPLETE stage=run-1 subtype={first.subtype}")
    raise RuntimeError("run 1 did not complete; there is no session to resume")
```

`first` is the recipe's record of the run, filled from the SDK's `ResultMessage`, and `payload` is its structured output. Any one condition marks the run incomplete: a subtype other than "success", a `session_id` of None, or an empty payload. The notebook prints `REVIEW-CYCLE-INCOMPLETE` and raises a `RuntimeError`. The follow-up run gets the same check with `stage=run-2`.